"Where the time went" is the last chart of the time chart in the claude-tag-oncall charts reference. It draws the buckets (time categories such as working or start-up) as one bar that partitions the window and sums to about 100%, with unaccounted time drawn and not hidden. Every segment is labelled with its percentage, and 0% buckets are named in the caption instead of drawn. Parallel work such as fan-out child jobs is a separate bar underneath, never added into the main one. The caption lists every bucket's share, and the verdict must be entailed by this breakdown.